**Q: Why did Salesforce get involved in Anthropic's safeguards work at all? Couldn't it just wait and see what came out?**

Meir Amiel, Salesforce's President and Chief Trust and Infrastructure Officer, gave the company's history with customer data as the reason. In an interview Anthropic published on December 18, 2026, he said: "Our customers have trusted us with their data for more than two decades. That experience is exactly why we wanted to help think this through with Anthropic rather than wait on the sidelines." The work in question concerned safeguards for frontier models. Amiel returned to the point at the end of the interview, saying that as the stakes get higher, Salesforce's responsibility is to keep earning that trust.